**Q: I want to send my collaborator the animation Claude Science made. It's basically just a video, so my underlying numbers don't go with it, correct?**

That's not correct. In Claude, the files behind Claude Science animations include the data they show. The same is true of the other interactive visualizations you can request: charts, networks, 3D views, and maps. Sharing one of these files means sharing the data inside it.

Check the file first, whichever way you plan to share. The warning covers both sharing the whole chat and sharing a single result from it.